**The iOS Session Join Pattern in the Zoom plugin**

The Zoom plugin is a Claude plugin for planning, building and debugging Zoom integrations. It lives at `partner-built/zoom-plugin` in the GitHub repository `anthropics/knowledge-work-plugins`. Its video-sdk skill includes a Swift example titled "iOS Session Join Pattern", stored at `skills/video-sdk/ios/examples/session-join-pattern.md`, which shows how an iOS app joins a Zoom Video SDK session.

The whole pattern is one function:

```swift
func joinSession(sessionName: String, userName: String) async throws {
  let token = try await tokenClient.fetchVideoToken(sessionName: sessionName, userName: userName)

  try videoSDK.initialize(with: initParams)
  videoSDK.delegate = self

  try videoSDK.joinSession(
    sessionName: sessionName,
    userName: userName,
    token: token
  )

  try videoSDK.audioHelper.startAudio()
  try videoSDK.videoHelper.startVideo()
}
```

The function takes two strings, a session name and a user name, and is declared `async throws`. Its body follows a fixed order: it fetches a token, initializes the SDK, sets the delegate, joins the session, and then starts audio and video.

The token comes first. `tokenClient.fetchVideoToken(sessionName:userName:)` receives the same session name and user name that the caller supplied, and it is the only line in the function marked with `await`. Its result is held in the constant `token`, which stays unused through initialization and the delegate assignment. It is then passed as the third argument of `videoSDK.joinSession(sessionName:userName:token:)`.

Two functions in the example share the name `joinSession`. The outer one is the function that the example defines, with two parameters. The inner one is called on `videoSDK` and takes three arguments, the extra one being the token.